"How to control costs and show ROI for Claude Code on Google Cloud" is a technical webinar available on demand on claude.com. ROI in the title stands for return on investment. The webinar is aimed at teams running Claude Code at scale, and it sets out to show them how to answer two questions that such teams eventually get: what Claude Code is costing them, and whether the results are worth the investment.